Claude Tag read-only mode, an organization setting that limits manual changes in claude.ai and Slack, fits two situations. The first is when you want changes to Claude's settings to pass through your pipeline, meaning the scripts or Terraform configuration that call the Claude Tag API (beta, Claude Enterprise organizations only). The second is when you notice that edits made by people are undoing values the pipeline put in place.